A publishing house shares a restricted manuscript from OneDrive with a freelance translator. The editor assumes the translator's Claude will refuse it, just as Claude does for the publisher's staff.

The staff refusals come from sensitivity label blocking, a Claude Enterprise beta in which an organization connects its Microsoft Entra tenant and picks Microsoft Purview labels to block. In Anthropic's Microsoft 365 connector, the list applies to everyone using a work or school account from that tenant, including people outside the Claude organization.

People outside the tenant are not covered. Labels aren't blocked for someone who connects with another tenant's account or a personal Microsoft account, even for a file the publisher shared with them. The translator signs in with a personal Microsoft account, so the publisher's list doesn't apply, and the editor has to rely on the publisher's own access controls.